**Q: I've used Claude Code for a while and have the habit of compacting before I step away for a long break rather than when I return. Is that the right order?**

That order matches the advice in Lydia Hallie's August 14, 2026 Claude Code article, which recommends running `/compact` before taking a break from the keyboard. The command replaces the conversation with a shorter summary, and writing that summary is much cheaper while the old conversation is still in the prompt cache, the server's stored state for tokens it has recently processed. The cache expires after an hour on a subscription, or after five minutes on an API key, where `ENABLE_PROMPT_CACHING_1H=1` makes it an hour. If you compact after the cache has expired, the summary costs more.